**Q: I assumed the TRES Finance plugin's tres-onboarding skill had all the code for uploading wallets, running reconciliation and so on packed into one big file. Is that how it works?**

No. The tres-onboarding skill holds no low-level logic of its own. Its SKILL.md describes it as "a conductor that keeps the onboarding moving forward while each sub-skill handles the details." For each of the 8 onboarding steps, it instructs Claude to invoke the dedicated sub-skill by name, read that sub-skill's SKILL.md and follow what it says. For wallet upload, for example, that sub-skill is tres-wallets-upload. What remains for Claude under tres-onboarding is moving smoothly from one step to the next and keeping the user oriented about where they are.